Inductive Bio says that its full suite of models spans all tiers of ADMET assays, where ADMET means absorption, distribution, metabolism, excretion, and toxicity. Its Claude marketplace listing names microsomal stability, efflux, CYP inhibition, brain penetration, and hERG inhibition, "and more." The company also states that models are fine-tuned to each customer's chemical space to advance predictive performance. Access to this full suite is by contacting Inductive Bio at https://www.inductive.bio/book-a-demo.